Yusuf, a DevOps engineer, scheduled a nightly job in the Code tab to update GitHub issues in Auto mode and found it waiting on an approval the next morning. He had assumed that Auto mode, where a safety classifier decides on built-in write calls, never asks.

In Claude Desktop on third-party (3P) deployments, when `toolPolicy` has no entry covering a built-in tool, Claude still asks the user in Auto mode in these cases:

- The call is to a GitHub tool in a Code session, including a scheduled task's run in the Code tab.
- The user set the tool to **Always ask** (Claude Desktop 20.12914.0 or later).
- The tool is one of the eleven Microsoft 365 tools that ask in Auto mode.

Before 20.12914.0, Microsoft 365 write tools in a Code session also ask. Yusuf's job falls under the first case.